# Support Q&A: notices after a Claude Code plugin is renamed or removed

These answers apply to plugins installed from a Claude Code marketplace whose `marketplace.json` catalog has a `renames` map. The map links each former plugin name to its current name, or to `null`.

**What does `Renamed to "code-formatter" in the "your-marketplace" marketplace` mean?**
The maintainer changed the plugin's name, and it now loads under the new one. The notice appears once, in `claude plugin list` and in the plugin's details under `/plugin`. Claude Code replaces the old key with the new key in `enabledPlugins` and `pluginConfigs` across the user, project, and local settings scopes.

**Why does the notice keep coming back for some people?**
Their plugin is enabled through managed settings, which Claude Code can't rewrite. The plugin still loads under its new name. The notice recurs until an admin updates `enabledPlugins` in managed settings.

**What does `Removed from the "your-marketplace" marketplace` mean?**
The map sets the plugin's old name to `null`, which records that the plugin is gone. Claude Code drops the old key from the user, project, and local scopes.

**A renamed plugin shows `Plugin "<name>" not cached at <path>`. What is the fix?**
Run `/reload-plugins` inside a Claude Code session.

**Why does a name change need migration at all?**
`name` identifies the plugin. Settings keys such as `enabledPlugins` and `pluginConfigs` refer to it, as does `/plugin install`, so altering it breaks all existing installs.

**Can a maintainer relabel a plugin with none of these effects?**
Yes. Setting `displayName` in `plugin.json` changes the label shown in `/plugin` and breaks nothing, provided `name` stays as it is.